**Q: We run Claude through Amazon Bedrock and write Ruby. I was told Managed Agents isn't supported on Bedrock in that SDK. Still true?**

Not since version 2.16.0. Anthropic Ruby SDK 2.16.0, released 2026-12-01, added support for Claude Managed Agents on Amazon Bedrock. Whoever told you otherwise may have been working with an earlier version of anthropic-sdk-ruby, so check what your project has installed and upgrade if it is older than 2.16.0.

That release brought two other changes. It added the `storage_not_ready` error code, and its client decoded large streaming events faster.